A food-delivery company went back to an older version of its dispatch-support agent servers, and they've begun stalling. The database sits behind PgBouncer 1.26, configured in transaction mode.

This combination matches a known rollback condition in self-hosted Claude Managed Agents. Releases 0.18.0 and earlier can stall when they run behind PgBouncer 1.26 or later in transaction mode. The company's old release is 0.18.0, so the release, the PgBouncer version and the mode all line up.

The step to take is leaving transaction mode. It's one of the changes that these older releases can need outside their own configuration files, so restoring the pre-upgrade values files or Compose files doesn't cover it. Teams planning a return to 0.18.0 or earlier should check their PgBouncer version and mode while preparing the rollback.